`product` names the product that produced a row's activity in the Claude API's Get Skill Usage response (Claude Enterprise plan, `read:analytics` scope). It is present only when the request grouped by `product`:

```
GET /v1/organizations/analytics/skills?group_by[]=product
```

Its value is one of the canonical Cost & Usage product names: `chat`, `claude_code`, `cowork`, `office_agent` or `chat_cowork_unified` (Chat and Cowork unified, meaning Cowork's features inside claude.ai chat). For an `office_agent` row, the per-surface breakdown is found in that row's `office_metrics` object.